The PHP SDK and the C# SDK are client SDKs for the Claude API, and Anthropic launched each of them in beta. The PHP SDK arrived first, on August 27, 2025, and is hosted on GitHub at `anthropics/anthropic-sdk-php`. The C# SDK followed on September 8, 2025, with its repository at `anthropics/anthropic-sdk-csharp`.